`ListMediaVersions` and `HardDeleteMediaVersions` are the only two grants held by the media-erasure role in Anthropic's Enterprise Frontier Safeguards (EFS) CloudFormation template for a customer-held S3 bucket. `ListMediaVersions` allows `s3:ListBucketVersions` when the prefix matches `media/*` or `safeguards-data/media/*`. `HardDeleteMediaVersions` allows `s3:DeleteObjectVersion` in those same folders. Anthropic assumes the role with the source identity `anthropic-efs-purge`. Reading objects, writing objects and using the bucket's KMS key are all outside its policy.